**Q: I'm fairly new to SQL. The validate-data checklist in Anthropic's Data Analyst plugin lists null handling, deduplication and filter verification. What would I have to confirm for each?**

A: All three belong to the data quality part of the skill's pre-delivery QA checklist. For null handling, you check the null rates (how often values are missing) in key columns and confirm that nulls are handled appropriately, which can mean excluded, imputed or flagged. For deduplication, you confirm that nothing is double-counted, whether because of bad joins or because of duplicate source records. For filter verification, you confirm that all WHERE clauses and filters are correct and that they cause no unintended exclusions.